A tool call that ought to succeed through a Keycloak realm can instead come back with `invalid_grant` or `invalid_client` as its `answer` in the session's deployment log. For a self-hosted Claude Managed Agents deployment whose workload authorization grants Keycloak accepts, one possible reason is time rather than a realm setting. Compare the time on Keycloak with the time on the deployment's servers: a gap of 30 seconds or more breaks the clock requirement.